Oksana builds internal reports for a retail chain. Her manager wants a weekly count of how many store managers installed a Claude-built inventory tool as an app and how many allowed its notifications. She plans to pull both numbers from Claude's logs.

The Compliance API gives her only part of this. For artifacts installed as apps (beta), it logs opening an app and access checks, and both appear as artifact views. It doesn't log installs, permission answers, or what an app does on the computer. Changes to the three organization settings, Install as app, App permissions, and Full access to the computer, aren't logged either.

Oksana can report artifact views for the inventory tool, noting that they include access checks as well as app openings. The install count and the notification answers aren't available from the Compliance API, so she asks the store managers for those directly.